Shift schedules for a restaurant chain are drafted by an agent on an inexpensive Claude model. Routine weeks come out fine. Trouble appears when three people request the same holiday off and the rules conflict, so the developer has been pasting those cases by hand into a stronger model and copying the answer back.

That manual habit matches a common multimodel pattern on Claude Platform: executor and advisor. A multimodel strategy pairs a lower-cost model with a frontier model. In this pattern, the executor is the model that carries out the task, and it escalates hard decisions to the advisor model.

For the scheduler, the executor keeps building the roster and escalates only the holiday conflict. The pairing exists so that most tokens are billed at the lower rate, which suits a job where difficult choices are rare.